An administrator named Rafael sets up laptops for a small analytics team. The analysts would like Claude Code to stop branching their conversations into background workers by its own decision, and they want the whole behavior switched off instead of one action blocked.

The behavior is fork mode, which lets Claude start a fork, a subagent that inherits the entire conversation. It is on by default from Claude Code v2.1.302, and in interactive terminal sessions from v2.1.232. To turn fork mode off, Rafael sets `CLAUDE_CODE_FORK_SUBAGENT` to `0`, following the same steps used to let Claude wait for a subagent.

The analysts keep manual control. A person can start a fork with `/subtask` followed by a task whether or not fork mode is on, or with `/fork` when agent view is turned off. The narrower alternative, adding `"Agent(fork)"` to `permissions.deny`, stops Claude's forks and leaves the mode on.